To learn what Claude was working on at the moment Office crashed or stopped responding, an admin needs the chat record from the Claude for M365 session. The affected user is the one who retrieves it. Suppose PowerPoint hung during a request: the admin asks that person to go to the Claude pane, select More options, and choose the item that saves the chat as a file. That item is named Download Transcript.